**Q: My search returns decent candidates in a poor order. Is there a model that just sorts documents by how well they match the query?**

That's a reranker. Voyage AI's rerankers take a query and a list of documents, then return the documents ranked by relevance to that query. You call them with `rerank()`, a separate method from the `embed()` used for text embeddings.

Start with `rerank-3`, which has the highest accuracy and is recommended for most applications. If speed and price matter more, `rerank-3-lite` is optimized for latency and cost.

You may also run into two older names. `rerank-2.5` is the previous generation of `rerank-3`, and `rerank-2.5-lite` is the previous generation of `rerank-3-lite`. Each of the four rerankers has a context length of 32,000 tokens.